**Q: I'm estimating costs. Does Anthropic charge me to upload PDFs to the Claude Files API? And if the upload is free, is asking about the PDF free too, since I only send an ID?**

The file operations cost nothing: uploading, listing and deleting files through the Files API are all free. Using a file is a different matter. When a Messages API request references an upload by its `file_id`, the file content used in that message is billed as input tokens.

So the short ID in your request doesn't make the document free to process. For your estimate, put zero next to upload, list and delete calls, and count the file content used in messages as input tokens.